**Which number do I report at the end of a cost-reduction search?**

*I have scores from model selection, several prompt rounds and a cheaper-config retest for our Claude app. Do I just quote the best one?*

Quote none of those. After the prompt climb, and after the one-cell retest if it promoted a cheaper configuration, re-sample effort around the chosen point at n>=3. Make that run the joint confirm: a pre-registered test of the full (model, prompt, effort) configuration together. Its result is the number to report. The earlier scores were selection scores, and sequential selections, each made on the data that chose it, overstate the combined win. Register the pass criteria before the confirm fires, and use held-out cases if you have any.